When a Code session in WSL (Windows Subsystem for Linux) starts under Claude Desktop on 3P's `allowedWorkspaceFolders` key, Desktop checks the folder list inside the distro, and `~` also means the distro user's home. The session will not start unless both bubblewrap and socat are present in the distro. Its shell commands can read the Windows drives mounted under `/mnt`. Setting `blockReadsOutsideWorkingDirectories` hides those drives, apart from any `/mnt` folders that are listed, but users can re-open them.